**How Claude Tag moves from single requests to sustained work**

In Claude Tag, Claude works in a team's channels, and four features build up its understanding of that team's work. Each one supplies a different kind of knowledge.

Connections show Claude which tools the team uses and what information is at hand. Corrections, given through memory and channel instructions, teach Claude how the team thinks. Untagged replies teach it when to act on its own initiative. Routines teach it when to start work without being asked.

The four features add up to three results. Claude has the team's context, colleagues can shape its work, and Claude keeps working toward a goal for weeks instead of only for one request.

That combination changes the scale of delegation. Claude can run independently across multiple channels, doing work that once depended on repeated prompts from a person. When Claude is present in several channels and several tasks are running at once, one person can delegate and steer work at the level of a team rather than one task at a time.

The person's role changes with the scale. Task-by-task direction gives way to setting goals and directing larger projects. The labor divides into three parts: the person sets the standard once, Claude handles the routine cases, and the person reviews only the decisions that matter.